Tuning a budget from real traffic requires knowing what thinking costs on that traffic. According to Anthropic's changelog, developers on the Messages API can get this from the responses themselves, which state how many of the billed output tokens were thinking tokens. In the changelog's words, "You can see what thinking costs on real traffic and tune your budget from that." The number comes from this response field:

```
usage.output_tokens_details.thinking_tokens
```